**Supplying a tool's answer from a Claude Code mod**

A mod can stand in for a tool entirely: Claude makes the call, the real tool stays idle, the user gets no permission prompt, and Claude receives only what the mod supplies. Since Claude has no other account of what happened, the supplied value needs to be complete, and for built-in tools it should match the result shape declared in the types for the installed build. A `tool.call` hook does this by skipping `next` and returning an object with a `result` field.